When the git credentials on a Claude Code self-hosted runner get a not-found answer from the git host, the session doesn't start and shows `This runner couldn't read`. Two causes produce that answer: a repository that doesn't exist, and one the credentials have no access to. If you started the session, pick the correct repository, or ask the runner's administrator to grant read access. In both cases, begin a new session afterward. Self-hosted environments are a public beta available on Team and Enterprise plans.